# Troubleshooting: the MCP server works from my machine but not as a claude.ai connector

**Symptom:** Claude Code and `curl` reach your MCP server from your laptop, yet adding it as a connector on claude.ai fails during connection or sign-in.

**Why the results differ:** Claude Code and `curl` connect from your machine, whereas claude.ai connects from Anthropic's servers. Test what Anthropic's side sees.

**Check DNS as an outsider.** Move to a network other than your own and run:

```bash
dig +short your-server.example.com
```

You need a globally routable address back. With split-horizon DNS, where a hostname resolves differently inside and outside your network, claude.ai may be receiving a private IP.

**Read the edge logs.** Responses with status `403` or `429` are the sign to look for when a web application firewall (WAF) may be blocking Claude. If needed, add Anthropic's published egress IP range, the addresses its outbound requests come from, to your allowlist.

**Inspect the second host, if you have one.** When the OAuth authorization server runs on a different host than the MCP server, that host must be reachable from Anthropic's egress range as well, and it must respond at `/.well-known/openid-configuration` or `/.well-known/oauth-authorization-server`. The MCP server's protected resource metadata has to name it in the `authorization_servers` field.

**Still failing?** Reproduce the error on claude.ai and take the reference ID from the error URL. It starts with `ofid_` and also appears in the error message. In `.../customize/connectors?step=start_error&flow_id=ofid_d32594c73257a651`, the value to copy for your report to Anthropic is `ofid_d32594c73257a651`.